# A note to a new teammate on our Claude API code

Welcome aboard. Our assistant talks to `claude-opus-5-6` through the Claude TypeScript SDK, `@anthropic-ai/sdk`, and four habits explain most of what you will see in the repository.

We resend history. The API is stateless, so a follow-up question only makes sense when the earlier `user` and `assistant` turns accompany it. A message thread would remove the need to send everything each time, but our code passes the full array:

```typescript
const history: Anthropic.MessageParam[] = [
  { role: "user", content: "My name is Alice." },
  { role: "assistant", content: "Hello Alice! Nice to meet you." },
  { role: "user", content: "What's my name?" },
];

const response = await client.messages.create({
  model: "claude-opus-5-6",
  max_tokens: 16000,
  messages: history,
});
```

We start every array with a `user` entry, because the API requires it. When someone sends two chat messages in quick succession, there is no need to join them yourself. Consecutive messages with the same role are allowed, and the API treats them as one turn.

We borrow types from the SDK. You will find no homemade `ChatMessage` or `ToolDefinition` interface here. A history is `Anthropic.MessageParam[]`, a response is `Anthropic.Message`, and a tool is `Anthropic.Tool`. Please don't redefine equivalents of these.

We identify failures by class. Calls sit inside `try`/`catch`, and the handler asks questions like `error instanceof Anthropic.RateLimitError`. The exception classes come with `import Anthropic from "@anthropic-ai/sdk"`. Never decide what went wrong by searching the wording of an error message, and put the base class `Anthropic.APIError` after the more specific checks.